The saved notes of a beekeeping-supply shop's support agent list the same hive-frame size four times and give two different shipping cutoffs. The developer wrote a string-matching script to remove repeats, and it cannot tell which cutoff is current.

This drift comes from how agents on Claude Managed Agents use a memory store: each write is local and incremental, made during the work at hand. Across many sessions, duplicates, contradictions and stale entries build up.

Dreams, a research-preview feature, handle the cleanup. A dream reads the existing memory store together with past session transcripts and produces a new, reorganized store. In it, duplicates are merged, stale or contradicted entries give way to the latest value, and new insights are surfaced. The developer starts one in the Python SDK with `client.beta.dreams.create()`, passing the store, 1 to 100 sessions and a supported model.